To reach Harness platform workflows from an MCP-compatible client, a user can go through a single server whose tools, resources, and prompts have been consolidated. That server appears in the Claude plugin marketplace under the name Harness MCP Server, and its listing names those three kinds of interface as the way the workflows are made available to clients.